**SharedArrayBuffer (SAB) in Zoom Web SDKs**

SharedArrayBuffer, abbreviated SAB, is required for four features in Zoom Web SDKs, according to the HD Video Resolution guide in the partner-built Zoom plugin (Anthropic's knowledge-work-plugins repository). Those features are sending 720p video, Virtual Background, gallery view with multiple videos, and background noise suppression. Without SAB, the maximum sending resolution is 360p, rendering is limited to a single video, and neither virtual background nor background noise suppression is available.